**Q: Cost is no object for one gnarly job. What's the top setting on Claude Sonnet 5 or Claude Sonnet 4.6, and is there a step just under it?**

The top setting is `max`, passed as `output_config.effort` in the Claude Messages API. Effort determines how many tokens the model spends on a response. On both Claude Sonnet 5 and Claude Sonnet 4.6, `max` is intended for tasks that need the absolute highest capability with no constraints on token spending, which matches your situation.

As for the step below, Claude Sonnet 5 has `xhigh`, aimed at the hardest coding and agentic tasks. On Claude Sonnet 4.6, the recommended levels are `low`, `medium`, `high` and `max`, with `high` serving complex reasoning where quality matters more than speed or cost.